**Can I see from the compliance feed when something gets attached to an agent session, and which session it went to?**

You can. The Claude API endpoint `GET /v1/compliance/activities` reports the type `platform_agent_session_resource_added` when a resource is attached to an agent session. Its object, `PlatformAgentSessionResourceAdded`, has two required identifiers: `resource_id` for the resource that was attached and `session_id` for the session that received it. With `actor` and the optional `id`, date, organization and workspace fields left out, an activity looks like this:

```json
{
  "type": "platform_agent_session_resource_added",
  "resource_id": "resource_01HX...",
  "session_id": "session_01HX..."
}
```

Both values are strings, so a single activity tells you what was attached and where.